**VectorIndex and BM25Index**

`VectorIndex` and `BM25Index` are the two Python search classes in the multi-search retrieval-augmented generation (RAG) pipeline of Claude Academy's "Claude with Amazon Bedrock" course. `VectorIndex` handles semantic search with vector embeddings, and `BM25Index` handles lexical keyword search. Their APIs are nearly identical. Each has `add_document()`, which adds a text chunk, and `search()`, which returns chunks along with scores. Because the two classes are so consistent, wrapping them in a single `Retriever` class is straightforward.